A tutor bot gave a student a confusing answer, and Farah wants to see the exact prompt and reply. Her traces show model names and token counts but no text.

The text lives in content attributes, which the Claude API and the Anthropic SDK put on OpenTelemetry spans only with the Full content setting. On the span for a Messages request, `anthropic.messages.create`, there are four:

- `gen_ai.system_instructions`: the request's `system` prompt.
- `gen_ai.input.messages`: the request's `messages`.
- `gen_ai.output.messages`: the response's `content`, as one `assistant` message.
- `gen_ai.request.stop_sequences`: a string array of the request's `stop_sequences`.

The first three are JSON strings that follow the OpenTelemetry `SystemInstructions`, `InputMessages`, and `OutputMessages` schemas, so Farah parses them before display. Content that is too large is shortened, and the span then has `anthropic.content.truncated` set to `true`.